How can a long-running agent alter its tool set without invalidating the reasoning it has already accumulated? On the Claude API, replayed thinking blocks verify only while the content ahead of them stays as it was sent (the preserved thinking prefix check). The approach is to freeze `tools` at its first-request value for the whole conversation and to express each change as a single appended message with `role: "system"`. This technique is called a tool change by value, and it requires the beta header `inline-tools-2026-09-15`.